Before automating Plugin uploads for a Claude Enterprise organization, a developer needs the right credential: an Admin API key with permission to write Plugins. The key is passed as a bearer token:

```bash
-H "Authorization: Bearer $ANTHROPIC_API_KEY"
```

For Create Plugin Version (`POST /v1/organizations/plugins/{plugin_id}/versions`) in the Claude Plugins API, the scope that key must hold is `write:plugins`. Claude Platform (Claude Console) organizations and HIPAA-readiness organizations have no access to this API.